**Q: I already run Opus 4.6 behind a live feature and I care most about writing good prompts for lots of users. Does the Shortcut and Hex webinar get into that?**

Prompting has its own topic, "Prompting in production," in Anthropic's on-demand webinar "Building Products on Claude Opus 4.6 — A Customer Success Story with Shortcut and Hex." It has two parts. Anthropic supplies its practical prompting guide for Claude Opus 4.6, which it presents as help for getting started. The Shortcut and Hex teams then add their own view, explaining how they think about prompting strategy at scale.